Three retry models were named on a Claude API request, yet a refusal came back with some of them untried. The schema is one possible cause. The API can accept a schema that it can't enforce on a fallback model, and then it attempts neither that model nor the ones after it, so structured outputs requests may see no fallback at all. The refusal's category is the other: an excluded category, from the requested model or from any fallback model, halts further tries. Both are early stops of the `fallbacks` list in the server-side fallback beta.